Hookify is a plugin listed in the Claude marketplace under the category Claude settings, and it carries the Verified developer tier. It lets a user create custom behavioral guardrails for Claude, meaning rules that act against behaviors the user does not want. Each rule lives in a simple markdown file, and the user does not need to write any code. The marketplace listing sums the plugin up as a way to "Easily create hooks to prevent unwanted behaviors by analyzing conversation patterns".